**claude.ai shows "Limit of 2 certificates reached" on our MCP tunnel. Is it safe to revoke the older CA? I figure running installs keep going until they restart.**

They don't. When a CA (certificate authority) is revoked, requests fail immediately on any install that still uses it. They keep failing until an Owner adds that CA again or you replace it.

A Claude Enterprise MCP tunnel holds 2 certificates at most, and revoking an unused one is how you make room for a new CA. Being older doesn't prove a certificate is unused, so make the choice with the person who runs the tunnel stack. The same limit appears during setup as a 400 with `maximum of 2 non-archived certificates`.